When Claude runs several threads in parallel on a user's request, each thread can use what has been stored in a common place and contribute to it as well. This two-way use applies to every thread. Anthropic calls the common store a shared project memory, and it is part of Claude Code's redesigned projects, announced in beta on September 17, 2026.